Reviewing work, resolving exceptions and advising clients are the tasks an accounting team can concentrate on once an agent performs the procedural steps in a client's books. Those steps come from the firm's own procedures, converted into checklists that can be reused. This division of labor is how the Claude marketplace listing for Meridian Connector for Xero describes the plugin.